**Shipping executables that Claude calls by name**

For Claude to run a plugin's program by its bare name in Claude Code, the file has to be on the Bash tool's `PATH`. One directory at the plugin root provides that for as long as the plugin stays enabled. The trade-off affects other products: claude.ai and Cowork won't install any plugin containing this directory, and distribution through claude.ai organization settings is no exception. The directory is named `bin/`.